**Designing a new agent loop for Claude Fable 5.2. One rule of thumb for managing the message history?**

Make it append-only: add new turns at the end and leave what was already sent untouched. The two exceptions are compaction and context editing, which you can use when the history needs to get shorter.

You get two benefits. The cache hit rate stays high, and none of the model's earlier thinking is dropped. The second benefit comes from preserved thinking on Claude Fable 5.2: altering the system prompt, the tools, or an earlier message between requests invalidates the thinking blocks that come after the change. If you compact, use compaction that keeps no earlier turns after the summary.